The job-post-builder skill in Anthropic's Small Business plugin defines a fallback for its DocuSign step. If DocuSign is unavailable or the browser flow fails at any step, Claude drafts an email through the connected mail connector, Gmail or Microsoft 365, with the offer letter attached and a note to upload it to DocuSign manually. Claude must show that draft to the user before sending. In the skill's words, the fallback "does not lower the approval bar; it is the same gate reached a different way."